The **Plugins** card in the Claude for Government admin portal takes a single file per upload, with either a `.zip` or a `.skill` extension. That file can be any of three things: one skill, one plugin package, or a marketplace archive. A marketplace archive holds several plugins; the downloaded ZIP of a repository that publishes a set of plugins is one example.